While wiring up an agent for a game studio's build pipeline, a developer hunts through editor autocomplete for one general-purpose class that describes a tool's settings. Instead, a family of similar names appears, one per tool.

In the typed SDKs for Claude Managed Agents, each entry of `configs` (the per-tool overrides of the prebuilt `agent_toolset_20260401`) is a member of a union, meaning a value that takes one of several types. The `type` field discriminates between the members. There are eight, one for each built-in tool: `bash`, `read`, `write`, `edit`, `glob`, `grep`, `web_fetch` and `web_search`. Examples include `BetaManagedAgentsWebFetchToolConfigParams`, `BetaManagedAgentsWebSearchToolConfigParams` and `BetaManagedAgentsBashToolConfigParams`.

The developer picks the member matching the tool to override. In C#, for instance, disabling URL fetching looks like this:

```csharp
new BetaManagedAgentsWebFetchToolConfigParams { Enabled = false }
```